**Q: Our HR team has a new policy ready to drop into the employee handbook. Is there anything in Anthropic's legal plugins that checks it before it goes in?**

Yes. The employment-legal (Employment Counsel) plugin in the anthropics/claude-for-legal GitHub repository includes a skill called `handbook-updates`. It diffs a proposed handbook change against the current version, meaning it sets the old and new language side by side as removed and added lines. It then flags ripple effects elsewhere in the handbook and impacts on state supplements, the state-specific additions that modify handbook sections. The skill is meant to be used when a user says "update the handbook", "add this to the handbook" or "handbook change", or has a policy ready for insertion, which matches your situation.